An aerial photography studio has pilots approve each flight slot that its agent wants to reserve. A pilot taps "yes", the app forwards the yes, and no slot ever gets reserved.

The approval was only half the reply. In Claude Managed Agents, a custom tool is a function the client executes, so approving a call doesn't produce its output. When an `agent.custom_tool_use` event has `evaluated_permission` of `"ask"` and the user agrees, two events go out in order: a `user.tool_confirmation` with `result: "allow"`, then a `user.custom_tool_result`. In TypeScript, with `callTool` as the studio's own function:

```typescript
await client.beta.sessions.events.send(session.id, {
  events: [{ type: "user.tool_confirmation", tool_use_id: event.id, result: "allow" }],
});
await client.beta.sessions.events.send(session.id, {
  events: [
    {
      type: "user.custom_tool_result",
      custom_tool_use_id: event.id,
      content: [{ type: "text", text: await callTool(event.name, event.input) }],
    },
  ],
});
```

Permission policies on custom tools start with `@anthropic-ai/sdk` 1.19.0.